Messages that Claude sends the user in the middle of a Cowork task reach a collector in one of two forms: as a response, when the collector captures Claude's responses, or as a length only, when `toolDetails` is the sole value captured. Claude Desktop v18.19841.1, dated 2026-12-01, made such messages possible in third-party (3P) deployments where `assistantResponses`, `userPrompts` or `toolDetails` appears in `otlpContentCapture`.